Someone who has recorded a session to the cloud through an app built on the Zoom Video SDK for Web finds the result in their account once that session has ended. The Zoom plugin's recording guide, part of its video-sdk skill in anthropics/knowledge-work-plugins, names the location in its key points: "Recordings are available in Zoom portal".